**Does "500" mean $500 or $5?**

It means $5, because the amount is counted in cents; a cap of $20 would be written "2000". Spending against that amount is calculated at public list rates. The figure can govern a single session, or it can sit on a deployment, in which case every session the deployment starts receives it. This is how the session budget in Claude Managed Agents works, a hard spending cap released on August 7, 2026.